The Claude Code commands `/feedback`, `/bug` and `/share` submit feedback, and all three are disabled when an organization on Claude for Enterprise has Zero Data Retention (ZDR) enabled. Submitting feedback sends conversation data to Anthropic, so feedback submission is blocked in the backend along with the other features that ZDR turns off.